To have a self-renewing JWT appear in a container for Claude API Workload Identity Federation (WIF), mount a token volume read-only:

```yaml
volumeMounts:
  - name: anthropic-token
    mountPath: /var/run/secrets/anthropic.com
    readOnly: true
```

Define `anthropic-token` as a `projected` volume with values such as `path: token`, `expirationSeconds: 600` and `audience: https://api.anthropic.com`, choosing the audience and lifetime your federation rule expects. Kubernetes replaces the JWT ahead of its expiry. The source type that holds those three fields is `serviceAccountToken`.